**Four tools and two permissions for Sentry triage**

Only four Sentry MCP tools are on the agent's allowlist: `search_issues`, `search_events`, `get_sentry_resource` and `analyze_issue_with_seer`. A separate limit applies to the OAuth grant, where the user unticks **Triage Issues** and **Manage Projects & Teams** on Sentry's approval screen so that **Inspect Issues & Events** and **Seer** are the only boxes left checked. These two independent restrictions make the tool list and the grant read-only in the Sentry triage quickstart, a scheduled Claude Managed Agent in anthropics/claude-quickstarts.